Planning read-only use of the Ahrefs API involves permissions, endpoint entitlements, usage units and licensing. The Claude marketplace plugin Ahrefs Skills - Automations.app, a set of Agent Skills for Ahrefs SEO research, includes a skill that does this planning with all four matters in view. That skill is called `ahrefs-api-readiness`.